Finding bugs, tidying code, and confirming that a change works are separate jobs in Claude Code, each with its own command. Correctness bugs are the focus of `/code-review`. If you want only cleanup, with the fixes applied for you, the neighboring command is `/simplify`. If you want the app to be run as a check that your change works, use `/verify`.